Oskar's contract-drafting app asks for confirmation before any plugin change that would throw away the conversation's prompt cache. A user clicks "Continue anyway", but the new plugin folder never arrives.

In the TypeScript Agent SDK, passing `holdOnCacheImpact` to `reloadPlugins()` holds a reload that would invalidate the cache. When the call resolves with `held: true`, the `addPlugins` folders aren't added. To add them regardless, Oskar calls `reloadPlugins()` on the running query `q` a second time with the same list and without `holdOnCacheImpact`:

```typescript
const first = await q.reloadPlugins({
  addPlugins: [{ type: "local", path: "/opt/drafts/plugins/clauses" }],
  holdOnCacheImpact: true
});

if (first.held === true) {
  // after the user confirms
  await q.reloadPlugins({
    addPlugins: [{ type: "local", path: "/opt/drafts/plugins/clauses" }]
  });
}
```

`addPlugins` requires Agent SDK v0.3.301 or later and Claude Code v2.1.301 or later.